**Planning next year's contract with two kinds of seats**

Hannah runs procurement at an engineering consultancy and keeps a spreadsheet of who has coding access in Claude and who has only the apps. With renewal approaching, she wonders whether that split will carry into the new contract.

Her organization holds legacy Claude Enterprise seats, Chat and Chat + Claude Code. Organizations on these seats switch to the single Enterprise seat model at their next renewal, upon signing a new contract. That one seat includes Claude Code, Cowork, Chat and more, so the two columns in her spreadsheet collapse into one.

HIPAA-ready organizations are the exception. They are provisioned with separate Chat and Chat + Claude Code seat types and are not eligible for the unified seat type. Questions about an upcoming renewal go to the organization's Anthropic Contact or Anthropic's Sales team.